**Questions a platform team asks before moving a research preview MCP tunnel in Claude Enterprise**

*Does a research preview tunnel stop working if we don't act today?*
No. A research preview MCP tunnel in claude.ai continues to work. Before you start its migration path, review four items: whether the organization has access to MCP tunnels, whether a Tunnels API key was used, the IP allowlist, and any Beta token.

*We were in the research preview. Are we already approved?*
Not automatically, because that earlier access doesn't carry over. Open the tunnel's page under **Organization settings > Tunnels**. A **Beta** badge or a **Beta token** there means the organization has access. When both are missing, request access to MCP tunnels from your Anthropic account team.

*We installed with a Tunnels API key long ago. Does it still matter?*
It does. Helm writes the key into the Secrets that hold its release history, so the key can be recovered from the cluster for as long as it isn't revoked. Have an Owner (the Owner or Primary Owner role) revoke it before the migration begins, and again whenever such a key is used later. The control is **Manage keys**, found under **Tunnels API** in **Organization settings > Tunnels**.

*The old tunnel never had an IP allowlist entry. Why would a new install need one?*
The two kinds of token are treated differently. The organization's IP allowlist puts no limit on where a research preview tunnel's token works, but it does apply to connect tokens. Any install that uses a connect token needs an entry on the allowlist.

*What is the rule for a Beta token?*
On release 3.0.0 or later, leave it unrotated when upgrading, since rotation disconnects the tunnel clients that use it.